Following an onboarding checklist copied from her previous job, an engineer at a pet-adoption marketplace tries to create a credential, add a teammate, and check the team's coding-assistant activity. None of the three screens she expects is in the sidebar.

Her new employer uses Claude Platform on AWS, where Anthropic operates Claude and AWS supplies authentication and access control. On this platform the Claude Console has no **API keys**, **Members**, or **Claude Code** pages. Each task lives elsewhere:

| Missing page | Where to go |
| --- | --- |
| **API keys** | AWS Console, under **Claude Platform on AWS → API keys** |
| **Members** | AWS IAM, which manages access |
| **Claude Code** | The **Usage** page of the Claude Console |

She rewrites the checklist so that keys and teammates are handled on the AWS side, while Claude Code activity is read in the general usage view.